**Does an organization admin need to be added to a new Claude workspace?**

No, and trying fails. Organization admins and billing members have a role in every workspace from the start, so the API turns down requests to add them and requests to remove them. Explicit membership is for people with other organization roles, such as user or developer. With the Anthropic Terraform provider, you declare it for those people with `anthropic_workspace_member`. Running `terraform destroy` on that resource takes the user out of the workspace.